Somewhere in eight months of correspondence, a wedding photographer agreed on a delivery date with a couple, and now Dev cannot find the message. He has connected his Titan business email account to Claude with the Titan Email plugin and wonders which of its tools deal with finding and opening mail. The plugin's Claude marketplace listing names ten. Searching is covered by `searchMsgs` and `searchThreads`. For messages and threads there are `getMsgBody`, `getThreads` and `getThreadMsgs`. Folders have `getFolders` and `getFolderMsgs`, and labels have `getLabels`, `getLabelMsgs` and `getLabelThreads`. These correspond to the email reading that the listing describes: searching, opening messages and threads, and browsing folders and labels. Dev can set each tool to Always allow, Needs approval, or Blocked in Claude's connector settings.